**Lower and upper limits on the advisor's `max_tokens` value**

`max_tokens` on an advisor tool definition (`advisor_20260301`, beta, Claude Messages API) caps what the advisor model, the stronger model consulted by the executor, can output per call. Its minimum is 1024. The upper limit depends on which advisor model is named in the tool: a value above that model's own output cap returns a 400 error. This Python definition uses the minimum:

```python
tools = [
    {
        "type": "advisor_20260301",
        "name": "advisor",
        "model": "claude-opus-5-6",
        "max_tokens": 1024,
    }
]
```